`zoomSdk.getUserContext()` is one of the Context APIs in the Zoom Apps SDK (`@zoom/appssdk`). It returns an object describing the user with four fields: `screenName`, `role`, `participantId` and `status`. The `role` field takes one of four values, `'host'`, `'coHost'`, `'attendee'` or `'panelist'`, while `status` takes one of three, `'authorized'`, `'authenticated'` or `'unauthenticated'`.

```javascript
const user = await zoomSdk.getUserContext();
// { screenName, role, participantId, status }
```